Marisol runs IT for a forty-person architecture firm on a Claude Team plan. Staff sign in to their other tools through the company's Okta account, and she wants Claude to work the same way. The firm's email domain is already verified.

She needs single sign-on (SSO), which is available for Team plans, Enterprise plans and Claude Console organizations. As an Owner or Primary Owner, she opens the **Organization and access** settings at claude.ai/admin-settings/organization. In the **Authentication** section she clicks "Setup SSO" (or "Manage SSO") and follows the guide for her Identity Provider (IdP), Okta. A Console Admin starts from **Identity and access** at platform.claude.com/settings/identity, a page that appears only after working with Sales to enable SSO or completing a merge proposal.

At the end, Marisol is prompted to Test Single Sign-on, which confirms that there are no errors and the configuration succeeded.